A pull request whose **Claude Code Review** check run reads **Code review timed out** or **Code review failed** has a review that never finished. First read the check run's summary, because Code Review in Claude Code sometimes reports there that it queued a new review automatically, and then waiting is enough. Without that notice, someone with write, maintain, or admin permission on the GitHub repository can start the review over with a comment. It has to be a top-level comment on the pull request, not an inline one, and its text is `@claude review`.